**The second call was allowed first. Does it wait its turn?**

It doesn't have to. Two calls are pending in a Claude Managed Agents session with async tools, say a backup and then a cleanup. Allow the cleanup first and it can begin while the backup is still undecided. The cleanup may also meet different surroundings from the ones you pictured, because other calls can alter files, the working directory of the shell and its variables during the wait. What you agreed to was the call's input, which is the whole scope of a `user.tool_confirmation`.